Two engineers at a travel startup each added settings for the same memory tool to a shared config file. Now Kwame, who is merging their work, wonders whether both entries can stay and how an entry says which tool it applies to.

In the Managed Agents API on Amazon Bedrock, such an entry is a `BetaManagedAgentsMemoryToolConfigParams` object, a configuration override for a specific memory tool. Its `name` field names the memory tool that the entry configures, and there can be at most one entry per tool. Kwame has to fold the two entries into one.

The `type` field is optional. When it is present, it must equal `name`:

```json
{ "type": "memory_append", "name": "memory_append", "enabled": true }
```

Kwame can also drop `type` and keep only `name` to identify the tool.